The build-dashboard skill in Anthropic's data plugin, published in the knowledge-work-plugins repository, sets a size limit for three chart types in its chart performance guidelines. Line charts should hold fewer than 500 data points per series, with downsampling if needed. Bar charts should have fewer than 50 categories. Scatter plots are capped at 1,000 points, and a larger dataset should be sampled to fit.